The login service at a freight-yard software firm accepts requests only from a short list of company IP addresses. A developer has made the yard-scheduling server reachable for Claude and is about to send an Owner the usual connector instructions.

Those steps may not apply. With a Claude Enterprise MCP (Model Context Protocol) tunnel, the developer first finds the right case whenever the OAuth authorization server is inside the network or its source-IP allowlist blocks Anthropic, as it does here.

- **The authorization server has no route on the tunnel:** set up OAuth sign-in through the tunnel in place of the standard connector steps.
- **It has a route but no split metadata has been published:** set the Tunnel OAuth configuration in place of the standard steps, which leave that option off.

The firm's login service has no route yet, so the developer starts by setting up OAuth sign-in.